Sofia moderates a hobby forum and is testing a model that labels posts as spam or not spam. It scores impressively, yet nearly all her sample posts are ordinary ones, and she suspects that answering "not spam" every time would look good too.

She is right to check. The "Class balance" item in the audit checklist (`references/audit.md`) of the eval-audit-and-sweep skill, in Anthropic's cwc-workshops repository, applies to classification-style evals and has Claude inspect the distribution of expected labels. A heavily skewed set lets a constant-prediction baseline, one that gives the same label to every input, look deceptively strong. The checklist's recommendation is to report the majority-class baseline, the score from always predicting the most common label, alongside the model scores. Sofia can then see how much her model adds over always saying "not spam".